The credit balance in a Claude Console organization linked to a Claude Max, Ultra, or Team plan is shared. All usage of the covered products in that organization (the Claude API, Claude Managed Agents, the Claude Agent SDK, and the playground) draws from it. To cap what one project spends, give the project its own workspace and set that workspace's spend limit.